**Briefing: what the Claude Security fix job keeps and what it removes**

*Subject.* The Claude Security plugin for Claude Code writes its fix output in two parts. The Security Lead agent hand-writes a working record, `patches.json`. The script `patch_artifacts.py` then reads that record and git's raw diffs and renders the products the user receives.

*Where the record lives.* It sits in the patch working ground, `<report dir>/.claude-security-run/patch-<ts>/patches.json`. Its content is one object whose `units` array has an entry for each selected finding.

*Where the products go.* The script will write only into a `patches/` directory within a report folder named `CLAUDE-SECURITY-<timestamp>`, and it refuses any other destination. The reason is that a mistaken path should never lead to an arbitrary directory being fenced with a `.gitignore`.

*What is preserved exactly.* The diff that git wrote reaches `F<n>.patch` with no change to its bytes. Files with CRLF line endings and files in encodings other than UTF-8 are included in that guarantee.

*What is removed.* Once the products are written, the entire working ground is removed. For that reason the record has no field that names a scratch directory or a saved diff. A fix attempt that was rejected is discarded along with it: neither its working tree nor its raw diff outlasts the run, because it was rejected.

*What remains of a rejected attempt.* The note for the declined unit states what blocked the attempt and gives its diffstat. A user looking into a declined finding therefore has that explanation and the diffstat, but not the rejected code itself.